**Worked Example: A Review That Posts Nothing**

A developer using the Code Review Plugin (from Anthropic's claude-plugins-official repository) runs this on a pull request (PR) branch:

```bash
/code-review --comment
```

The `--comment` flag posts the review as a PR comment, yet nothing appears. The developer first rules out the cases in which reviews are skipped. The PR is open rather than closed, it is not a draft, it is neither trivial nor automated, and it has no earlier review. One listed cause is left: no issue scored 80 or higher, so no comment was needed.

Suppose, for illustration, that the agents raised two issues, scored 50 and 75. The plugin scores each issue independently on a scale of 0 to 100, weighing evidence strength and verification. Had one of them been a claimed violation of CLAUDE.md, the repository's guideline file, scoring would also have verified that the guideline explicitly mentions the issue. Both scores fall under the default threshold of 80, which filters low-confidence issues, so both are dropped.

The developer can accept this result. According to the plugin's README, issues at 80 or above are usually correct, and users should trust the filtering because the threshold prevents noise.

Alternatively, the cutoff can be moved. It is set by one line in the command file `commands/code-review.md`:

```markdown
Filter out any issues with a score less than 80.
```

The `80` can be changed to any preferred threshold from 0 to 100. With a value of 70, the issue scored 75 would pass the filter and the one scored 50 would still be removed.